**Keeping up with what Claude can do**

AI capabilities keep changing, so it helps to have a way of finding the current limits firsthand. A user can attempt something in Claude, notice the point at which it no longer works, and then ask Claude for the reason. Claude Academy's course "AI Fluency for Scientists (beta)" calls this skill "feeling around" the edge of Claude's capabilities.